Aaliyah builds apps through a Claude Console organization at a small game studio. She has read about setting a default install rule for a whole catalog of Plugins over HTTP and wants to add it to her deployment scripts.

Her organization type rules it out. The Plugins API, which includes the Update Plugin Marketplace endpoint (`POST /v1/organizations/plugin_marketplaces/{marketplace_id}`), is offered only to Claude Enterprise organizations. Claude Platform (Claude Console) organizations like hers cannot use it. There is a second exclusion as well: organizations that have HIPAA readiness enabled don't get the Plugins API either. Before writing any code against this endpoint, a developer should confirm two things, that the organization is Claude Enterprise and that HIPAA readiness is not turned on. Where both hold, the call takes an Admin API key with the `write:plugins` scope.